The Claude in Chrome connector lets Claude Cowork gather data from websites in the user's browser. With it, Claude opens a site such as FRED, a source of economic data, in a new browser tab and pulls indicators directly from the site. GDP growth and inflation (CPI) are typical examples. Claude can then combine those values with figures from local files to produce one deliverable.